# Which ID goes where in the Claude Tag API

Several kinds of identifiers appear in an audit through the Claude Tag API, which is in beta and limited to Claude Enterprise organizations. Some are the API's own prefixed IDs, and some are Slack's.

**`slch_` identifies a Slack channel.** It is the `id` of an object whose `type` is `slack_channel`, and it is the value to send when retrieving a channel. You obtain it through a lookup by Slack ID. In a Slack Enterprise Grid, repeat the lookup with the Grid's ID. When neither attempt finds the channel, read its workspace with inherited values.

**Slack's own IDs sit in the `slack` object.** A channel response includes, for example:

```json
"slack": {
  "workspace_id": "T01ABCD2EFG",
  "channel_id": "C05HJKL6MNP"
}
```

**`slws_` identifies a workspace, but List Slack Channels doesn't take it.** For that call, send Slack's ID from the workspace's `slack.workspace_id` field.

**`capp_` identifies a Bundle**, a named set of access such as connectors and repositories. In the Python SDK it is the argument for listing the Bundle's attachments, which are called targets:

```python
targets = client.beta.organization.claude_tag.bundles.targets.list(
    "capp_011CZkZjLP1cWxj5EtMmdgbq"
)
```

Looping over `targets` pulls additional pages automatically. The result doesn't cover all of Claude's access.

**`btgt_` identifies one target.** The target refers back to the earlier IDs: type `slack_channel` gives an `slch_` value in `slack_channel_id`, and type `slack_workspace` gives an `slws_` value in `slack_workspace_id`, which also covers the channels of that workspace.